**`hillclimb` for preserved-thinking fixes**

The Claude API skill's `hillclimb` subcommand is the loop to use for preserved-thinking fixes once a project has an eval. On preserved-thinking models such as Claude Fable 5.1, Opus 5.5 and Sonnet 5.5, edits to earlier turns can cause the API to drop the reasoning after the edit point. The hill-climb takes the drop count as its metric. Each round makes one change, measures it, and then either keeps or reverts it.